Backend developer Ines wants one shortcut to work only while she types a message in Claude Code, another only when a permission dialog appears, and a third everywhere.

Each block in Claude Code's `~/.claude/keybindings.json` has a `context` field that sets where its bindings apply. The values relevant to her daily work are:

- `Global`: everywhere in the app
- `Chat`: the main chat input area
- `Autocomplete`: while the autocomplete menu is open
- `Confirmation`: permission and confirmation dialogs
- `PermissionPrompt`: a permission prompt you can report as unwanted, or a `Blocked by auto mode` prompt
- `Task`: while a task runs in the foreground
- `Transcript`: the transcript viewer
- `HistorySearch`: history search mode (Ctrl+R)

Ines therefore writes three blocks, one with `"context": "Chat"`, one with `"context": "Confirmation"` and one with `"context": "Global"`, and puts each keystroke in the matching block.